MCP tools and MCP resources differ in who chooses to bring data into the conversation. If an MCP server has a tool that fetches data, Claude decides when to call it. A resource is data the server offers for a person to attach to a message. The resource suits cases where the person already knows exactly what Claude needs. Someone booking meeting rooms, for example, can attach the workshop agenda in Claude Code and write "Book a room for each talk."